A response body with `"type": "invite_deleted"` tells a Claude API client that a pending organization invite has been removed. This `type` value never varies for Invites. Next to it sit two string fields, `invite_id` and the deprecated `id`, each giving the ID of the invite in question. An object of this three-field shape is what the Delete Invite endpoint sends back after a successful `DELETE /v1/organizations/invites/{invite_id}` request.